Hire, termination, investigation, leave, accommodation, classification, country expansion, policy project and other are the categories available for sorting a new employment matter in Anthropic's claude-for-legal repository. They are the matter types that the employment-legal plugin's matter-workspace skill lists for its intake interview, the short set of questions asked when a user runs `/employment-legal:matter-workspace new <slug>` to open a workspace for a client or engagement.